`items` is the read-only list returned by the `anthropic_beta_bedrock_memory_stores` data source in the Anthropic Terraform provider (public beta). Every entry describes one memory store through seven read-only attributes: `archived_at`, `created_at`, `created_by_me`, `id`, `name`, `resource_arn` and `updated_at`. The `name` attribute holds the human-readable name of the store.

```hcl
data "anthropic_beta_bedrock_memory_stores" "example" {}

output "store_names" {
  value = [for s in data.anthropic_beta_bedrock_memory_stores.example.items : s.name]
}
```